# Checklist: bringing existing Claude Platform on AWS resources under Terraform

Work through these checks before importing resources into a configuration that uses the Anthropic Terraform provider on Claude Platform on AWS.

**Does the provider block name an existing workspace?** This platform uses `workspace_id` where the Claude API uses `organization_id`. The value says which workspace the provider acts in, and `terraform plan` needs that workspace to exist already. Claude Models on Google Cloud (Anthropic managed) follows the same rule.

**Do the cloud credentials have the right reach?** Review this in IAM. The cloud's IAM determines what the credentials can touch, and `workspace_id` has no say in it.

**Is every type usable here?** Compare the configuration with this list. Types with `beta_` in the name call a beta API.

- Workspaces and keys: `anthropic_workspace`, `anthropic_beta_workspace`, `anthropic_external_key`
- Telemetry and settings: `anthropic_telemetry_destination`, `anthropic_beta_telemetry_destination`, `anthropic_compliance_settings`
- Agents and environments: `anthropic_beta_agent`, `anthropic_beta_environment`
- Vaults: `anthropic_beta_vault`, `anthropic_beta_vault_credential`
- Skills: `anthropic_skill`, `anthropic_beta_skill`
- Memory: `anthropic_beta_memory_store`, `anthropic_beta_memory`
- Models: the `anthropic_models` data source

Any data sources belonging to `anthropic_workspace`, `anthropic_external_key`, `anthropic_telemetry_destination`, `anthropic_skill`, or the agent, environment, vault and memory resources are usable as well.

**Is the team expecting protected imports?** `anthropic_workspace` and `anthropic_skill` have a `deletion_protection` argument, which blocks destroying or replacing the resource while it is on. It is `true` unless set otherwise, and importing a resource doesn't change that: an imported skill is protected, as is one that an earlier provider build created. To see whether another type has the argument, look at its page on the Terraform Registry.